**Who decides how long memory files are kept?**

*Claude memory tool. ZDR eligible or not? And is retention of the files my setting or Anthropic's?*

It is eligible for ZDR (zero data retention), with one qualification: restrictions apply to Covered Models, so eligibility is not unconditional for every model that supports the tool. Retention of the memory files is in your hands. The memory tool, available on Claude 4 and later models, uses client-side storage, meaning that Claude requests file operations under `/memories` while your application runs them against infrastructure you control. You choose where and how the data is stored. Before relying on the eligibility, find out whether the model you call is a Covered Model and which restrictions apply to it.